**Q: How does my web app find out who is spotlighted in a Zoom Video SDK session when that changes?**

Subscribe to `video-spotlight-change`. In the Zoom Video SDK for Web, this event fires when the spotlight list changes. Its payload has a single field, `spotlightList`, which is an array of objects, and each object contains a numeric `userId`. The entries are objects rather than bare numbers, so read `userId` from each one to get the IDs. The events reference in the partner-built Zoom plugin for Claude, kept in Anthropic's knowledge-work-plugins repository, gives this signature:

```typescript
client.on('video-spotlight-change', (payload: {
  spotlightList: { userId: number }[];
}) => {});
```